**Surely combining thinking and tools is Opus-only? I'd like to use Haiku.**

It isn't limited to Opus. Claude Haiku 5.5 and Claude Haiku 4.5 both support thinking with tool use on Claude Platform. The supported model IDs, grouped by family, are these:

- **Haiku:** `claude-haiku-5-5`, `claude-haiku-4-5-20251001`
- **Sonnet:** `claude-sonnet-5-6`, `claude-sonnet-5-5`, `claude-sonnet-5`, `claude-sonnet-4-6`
- **Opus:** `claude-opus-5-6`, `claude-opus-5-5`, `claude-opus-5`, `claude-opus-4-8`, `claude-opus-4-7`, `claude-opus-4-6`, `claude-opus-4-5-20251101`
- **Fable:** `claude-fable-5-2`, `claude-fable-5-1`, `claude-fable-5`
- **Mythos:** `claude-mythos-5-2`, `claude-mythos-5-1`, `claude-mythos-5`, `claude-mythos-preview`

Two of the twenty IDs carry a date suffix, `claude-haiku-4-5-20251001` and `claude-opus-4-5-20251101`, so copy those in full.